**Claude Code Q&A: OpenTelemetry attributes and metrics**

*What did Claude Code add to its OpenTelemetry output between 1.0.28 and 1.0.51? I'd like to tell operating systems and terminals apart.*

Three releases matter here. Version 1.0.28 added two attributes to OpenTelemetry (OTEL) logging, `terminal.type` and `language`. Version 1.0.39 added a new Active Time metric. In 1.0.51, the OTEL resource began including `os.type`, `os.version`, `host.arch` and `wsl.version`. The last of those is conditional, since `wsl.version` is included only if Claude Code is running on Windows Subsystem for Linux. For your purpose, terminal information dates from 1.0.28 and operating system information from 1.0.51.